**Q: Where else, outside finance, could Kepler's approach to verifiable AI be used?**

Anthropic's April 30, 2026 article on Kepler, the startup behind Kepler Finance, says the architecture applies wherever professionals need verifiable answers from large document collections. It gives two examples. Healthcare providers could use it when reconciling clinical trial data against treatment protocols, and legal teams could use it when tracing precedent across decades of case law. In each field the article describes the same division of labor: Claude reasons about the question, and infrastructure guarantees the answer. In Kepler Finance, that infrastructure includes deterministic execution environments that Claude can invoke for operations that must be provably correct, such as computing a ratio or resolving a fiscal period.